Since its port from Text Completions to `client.messages.create()`, a wedding-speech drafting site has been flagging perfectly finished speeches as "ended for an unknown reason." Its check recognizes only two values of `stop_reason`, the field that reports why Claude stopped generating.

Both existing branches remain valid in the `anthropic` Python SDK 1.x, because `"stop_sequence"` and `"max_tokens"` carry over to the Messages API. What the check lacks is a value that is new with Messages: `"end_turn"`, which is reported for a normal completion. One added branch covers it:

```python
def describe(stop_reason):
    if stop_reason == "end_turn":
        return "finished normally"
    if stop_reason == "stop_sequence":
        return "hit a stop sequence"
    if stop_reason == "max_tokens":
        return "hit the token limit"
    return "unknown"
```